**Design note: what Anthropic can do in your AWS account with EFS customer-owned storage**

Customer-owned storage, part of the Enterprise Frontier Safeguards (EFS) beta, places a workspace's data in an Amazon S3 bucket that you own. Anthropic reaches that bucket through IAM roles that a setup file creates in your account.

*The entry point.* Calls arrive from IAM roles in Anthropic's AWS account, named with the prefix `anthropic-storage-broker-` or `anthropic-review-broker-`. They make two calls, `sts:AssumeRole` and `sts:SetSourceIdentity`, which are also the two that a narrow AWS organization policy exception must permit. Their only targets are this setup's roles in the account that holds the bucket, and the setup files grant those callers nothing more.

*Who does the work.* After those calls, Anthropic's activity in Amazon S3 and AWS KMS runs as the setup's roles. Those roles are principals in your own AWS account.

*Limits on the encryption key.* Every KMS permission a role holds is scoped to the one key that the setup file creates for the bucket. In addition, `kms:GenerateDataKey` and `kms:Decrypt` carry a `kms:ViaService` condition naming Amazon S3 in the bucket's region. A role can use the key to encrypt and decrypt by way of Amazon S3, but it can't do so by calling AWS KMS directly.

*Where to verify this.* The CloudFormation template or Terraform file from the Claude Console's **Create in AWS** step spells out each role's full policy, with all actions and conditions. Review it before running it.